**Decision guide: is Anthropic's Level 2 security workshop a fit?**

These questions help a prospective attendee judge "Claude for Security Leaders, Level 2: From Findings to Fixes at Scale" against Anthropic's description of it.

**Does your role match?** The audience is security individual contributors and leaders, from engineers, analysts and architects to managers, directors and VPs. The listed fields are application and product security, security engineering, security operations, cloud and infrastructure security, and DevSecOps. Engineering leaders who own the security of their code are included too.

**Do you have the background?** Either of two routes qualifies: you have finished Cyber Level 1, or you already use Claude for security work.

**Is there real work waiting?** The workshop is meant for people who have a backlog, a scanner or a release process they want Claude to help with.

**Can you spare the time?** The session is free and virtual, and it runs for 90 minutes. Anthropic offers it on multiple dates.

**Are the takeaways useful to you?** Anthropic says attendees leave with:

- a threat model they can correct and reuse on every scan
- a repeatable way to check, rank and assign a scanner backlog
- a fix workflow that ends in a tested, reviewed pull request
- a sample Semgrep rule to adapt for their own code
- a ranked list of every place the flaw lives in the workshop's practice app

The ranked list describes the practice app, while the Semgrep rule is a sample that attendees can adapt to their own code.